A freelance developer, Hana, hears that Claude can test the servers she builds for clients. Before she adds anything, she wants to know whether she has to sign up somewhere or whether it works straight away.

For the MCPJam connector in the Claude marketplace, two things are required: an MCPJam account and access to a project. The connector links Claude to MCPJam projects and works with the hosted resources in them, such as saved MCP servers and evaluation suites, so adding it to Claude is not enough on its own. Hana therefore needs her own MCPJam account, and she needs access to the project that holds the servers she wants to test. With both in place, she can have Claude browse those servers and launch evaluation runs.